**I've only used offset paging before (`offset=40`, `page=3`). How do I walk a long plugin version history in the Claude Enterprise Plugins API?**

The Plugins API pages with a cursor rather than an offset or a page number. Each list response carries up to `limit` rows and a `next_page` string. Copy that string, exactly as you received it, into the `page` parameter of the following request:

```
GET /v1/organizations/plugins/{plugin_id}/versions
GET /v1/organizations/plugins/{plugin_id}/versions?page={next_page}
```

Keep going until a response has `next_page` set to `null`, which marks the end of the list. The cursor is opaque, meaning its contents are not for your code to interpret. Don't parse it, edit it, or build one of your own.